**Questions and answers: `e.type` in the Claude API Python SDK**

*What does `e.type` hold?*
It holds the error type string that the Claude API returned. `anthropic.APIStatusError` is the Python exception for a non-2xx HTTP response, and every subclass of it has the `.type` property. Typical values are `"invalid_request_error"`, `"authentication_error"`, `"rate_limit_error"` and `"overloaded_error"`.

*Why read it when the status code is available?*
The property lets a handler sort errors by a descriptive name. A branch on `"overloaded_error"` says what it handles without the reader having to remember that the status is 529.

*Can one `except` clause separate rate limiting from overload?*
Yes. Catch `anthropic.APIStatusError` and compare `e.type` inside the clause:

```python
try:
    msg = client.messages.create(...)
except anthropic.APIStatusError as e:
    if e.type == "rate_limit_error":
        ...  # handle rate limiting
    elif e.type == "overloaded_error":
        ...  # handle overload
    elif e.type == "billing_error":
        ...  # billing or payment problem
    else:
        raise
```

*Are `"billing_error"` and `"permission_error"` the same status?*
No. A `"billing_error"` comes with HTTP 402, while a `"permission_error"` comes with HTTP 403. The first points to billing or payment, and the second to a credential that is not allowed to do what was asked. Neither is retryable.

*Is every `"rate_limit_error"` safe to retry?*
Most are, with backoff. The exception is a 429 that results from a monthly spend cap.

*Does the clause above catch a network failure?*
It does not. A failure that happens before any response raises `anthropic.APIConnectionError`, which in Python is a sibling of `APIStatusError` and needs its own `except` clause.